The last shared block, either the system prompt or the tool definitions, is where `cache_control` goes in a Claude API pre-warm, the `max_tokens: 0` request that fills the prompt cache early:

```json
"system": [
  {"type": "text", "text": "<large shared prompt>", "cache_control": {"type": "ephemeral"}}
]
```

Do not mark the placeholder user message, which can be any non-whitespace string and is read during prefill but never answered. Avoid top-level automatic caching too, since it would key the cache to the placeholder.